**Q: I seem to remember Claude Code having a print mode flag that helps prompt caching work across different users. Did I get that right?**

Yes, you remembered correctly. The flag is this one:

```
--exclude-dynamic-system-prompt-sections
```

Claude Code 2.1.98 added it to print mode, the non-interactive mode run with `claude -p`. Its stated purpose is "improved cross-user prompt caching", that is, better prompt caching across different users. The changelog lists the flag for print mode specifically, so that is the mode in which to pass it, on version 2.1.98 or later.